Suppose you backed up the database of a self-hosted Claude Managed Agents deployment, later rotated the encryption key, and now restore that backup. One key is not enough: the server needs the current key and the one that was in use at backup time, both in its Secret or `.env`. The newest key belongs in `CMA_STORE__CREDENTIALS_ENCRYPTION_KEY`. The backup-era key belongs in `CMA_STORE__CREDENTIALS_ENCRYPTION_KEYS_RETIRING`. Put both values in place before the restored deployment's server starts.